Three requests are enough to carry a coding agent through a 4-minute test run on the Claude Messages API. What the application adds to `messages` differs each time: first the user's task, then an immediate result marking the `run_tests` call as `"running"`, and finally, when the tests finish, a result for Claude's `wait` call plus a second `run_tests` result with the outcome. No request is open between the second and the third. This sequence is async tools at work.